**Q: On our Claude Team plan, does each member get a personal Claude API credit allowance? And could heavy API use end up on our Team invoice?**

Members don't get separate allowances. The Claude Team plan includes monthly credits for the Claude API, and the credits for every seat are combined into a single monthly balance for the team. That pooled balance has a ceiling of $500, so adding seats raises it only until it reaches that cap. On your second question, this Claude API usage is never charged to your Claude plan. A different feature, usage credits, can add charges to a Team bill for usage beyond seat limits when it is enabled.